**A Ruby script for Claude on Bedrock that works without a region argument**

No region appears in this Ruby code, because the default credentials read it from `AWS_REGION`:

```ruby
require "anthropic"

client = Anthropic::BedrockClient.new

message = client.messages.create(
  model: "us.anthropic.claude-opus-4-6-v1",
  max_tokens: 256,
  messages: [{role: "user", content: "Hello, world"}]
)
```

The variable has to hold a region covered by `us.`, such as `us-west-2`. Writing `aws_region: "us-west-2"` in the constructor is the explicit alternative. Since models numbered 4.6 or lower can answer the latest SDK's API version (`2026-10-21`) with a 400 on `bedrock-runtime`, the installed version is kept pinned. The Anthropic SDK class at work is `Anthropic::BedrockClient`.